A skill inside a Plugin can collide with an organization skill that the Claude Plugins API does not list. If the Plugin is headed for the organization's library marketplace and the two skills share a name, Create Plugin (`POST /v1/organizations/plugins`, Claude Enterprise only) rejects the upload with a 409. There are two ways out: give the Plugin's skill a different name, or go to claude.ai and remove the organization skill. The response reports the name in `details.skill_name` and sets `error_code` to `skill_name_taken`.